Code that parses Glean errors cannot count on a fixed format in most cases. Leaving aside `/search` responses with status `403` or `422`, no body schema is published for 4xx responses or for any `/getdocuments` error, so the body may be plain text or empty. Compatible backends at times fill it with their own shape, which Anthropic's enterprise-search skill (claude-tag-plugins repository) classes as a backend convention outside Glean's spec: `{"detail": "..."}`.